**`public_key` and `verifier_key`: one key, two encodings**

`public_key` and `verifier_key` describe the same key in a `log_keys` entry of the Access Transparency transparency log (Compliance API, beta). `public_key` is the DER `SubjectPublicKeyInfo` in base64. `verifier_key` is a C2SP note-verifier string:

```text
<origin>+<key_hash>+<base64 key>
```

Its base64 part is not the bare DER key, because a type identifier comes first. For `ecdsa_p256_sha256` the identifier is the byte `0x02`. For `ml_dsa_65` it is the byte `0xff` followed by the text `axt.anthropic.com/ml-dsa-65`.